An event planner's web developer wants staff to add a new job by typing a short phrase to a chat bot. Where in the server code should that typed text be caught, and what happens next?

Zoom's `task-manager-sample` for Zoom Team Chat handles task creation in the `bot_notification` event, where the command text is available as `cmd`. The Zoom plugin's Team Chat samples reference shows the create step of its CRUD (create, read, update, delete) pattern:

```javascript
case 'bot_notification': {
  if (cmd.startsWith('create task')) {
    const taskData = parseTaskCommand(cmd);
    const task = await db.createTask(taskData);
    await sendTaskCreatedMessage(toJid, accountId, task);
  }
}
```

The branch runs only when `cmd` starts with `create task`. The bot then parses the command with `parseTaskCommand(cmd)`, stores the result with `db.createTask(taskData)`, and replies using `sendTaskCreatedMessage`.